**Code review: context settings for a support chatbot on Claude Sonnet 4.6**

The pull request adds the memory tool, which lets the agent save notes to persistent storage across sessions, plus this Python configuration for the Claude API:

```python
betas = ["context-management-2025-06-27", "compact-2026-01-12"]
context_management = {
    "edits": [
        {
            "type": "clear_tool_uses_20250919",
            "trigger": {"type": "input_tokens", "value": 200_000},
            "keep": {"type": "tool_uses", "value": 6},
        },
        {
            "type": "compact_20260112",
            "trigger": {"type": "input_tokens", "value": 180_000},
        },
    ],
}
```

**1. Name the problem behind each addition.** The first edit is tool-result clearing, which drops old tool outputs, and the second is compaction, which summarizes the conversation. Together with memory, they solve three different problems. Every layer adds as much complexity as capability, in settings to tune and interactions to trace, so please state which problem this chatbot has for each one.

**2. Remove memory.** Our product spec says each conversation is independent. Cross-session persistence is unnecessary here and would carry unwanted state from one conversation into the next.

**3. Memory is not a backup.** The description calls it a safety net for anything the edits drop. It preserves what gets saved without loss, but it holds only what the agent judged worth saving.

**4. On the reply that "1M tokens makes both edits pointless."** Sonnet 4.6, like Opus 4.6, has a 1M-token window, which lets more verbatim detail stay and lets lossy steps happen less often. Stale tool results still pile up as quickly as on a 200K model, because only the hard limit sits elsewhere. Decide on the edits from how this chatbot's context grows, not from the window size.